**Questions and answers: extending a TypeScript Agent SDK script**

The starting point is a Claude Agent SDK program that prints a summary of a repository's open TODOs. This version has two added options, `fallbackModel` and `settings`.

```typescript
import { query } from "@anthropic-ai/claude-agent-sdk";

for await (const message of query({
  prompt: "Summarize the open TODOs in this repo",
  options: {
    model: "claude-sonnet-5",
    fallbackModel: "claude-opus-5",
    allowedTools: ["Read", "Glob", "Grep"],
    maxTurns: 8,
    cwd: "/path/to/repo",
    settings: "/path/to/session-settings.json",
  },
})) {
  if (message.type === "result" && message.subtype === "success" && !message.is_error) {
    console.log(message.result);
  }
}
```

*Which message carries the summary?*
The result message does. The script imports `query` from `@anthropic-ai/claude-agent-sdk`, walks its messages with `for await`, and logs `message.result` only for a message of type `"result"` with subtype `"success"` and no error flag.

*What happens if `claude-sonnet-5` is overloaded or unavailable?*
The session moves to the backup named in `fallbackModel`, here `claude-opus-5`. Python spells the option `fallback_model`. The two models must differ in TypeScript, where a fallback equal to `model` throws an error at startup.

*Does the session stay on the backup?*
It does not. The primary is tried again at the start of every user turn, which brings the session back to it when the outage is over.

*What does `settings` do?*
It adds settings for this one session. The example passes the path of a settings file. An inline JSON string works too, in TypeScript and in Python, and TypeScript accepts a settings object as a third form.